**Q: I thought the Claude Java client's `fromEnv()` only worked with `ANTHROPIC_API_KEY`. I've logged in with the `ant` command instead. Do I still need to export a key?**

No. `AnthropicOkHttpClient.fromEnv()` in the Anthropic Java SDK can resolve any of three kinds of credentials:

- the `ANTHROPIC_API_KEY` environment variable
- the `ANTHROPIC_AUTH_TOKEN` environment variable
- a profile created by `ant auth login`

Your login profile therefore counts, and the code is identical in all three cases:

```java
import com.anthropic.client.AnthropicClient;
import com.anthropic.client.okhttp.AnthropicOkHttpClient;

AnthropicClient client = AnthropicOkHttpClient.fromEnv();
```

A teammate who exports an API key and one who uses an auth token can both run that line unchanged.